`platform_federation_issuer_archived` is an activity type in the Claude Compliance API feed, available from `GET /v1/compliance/activities`. It records that an OIDC federation issuer was archived. A federation issuer is a registered external identity provider that federation rules can trust for workload authentication. The activity's `federation_issuer_id` field holds the tagged ID of the archived issuer, and it comes with an `actor` and the optional `id`, `created_at`, `organization_id` and `organization_uuid`.